When a long chat with Claude has to be shrunk into a summary, six things need a place: what the user wants, what is finished, what went wrong or was corrected, what is underway, what has not been started, and which details are needed to go on. A Python recipe in the Claude Cookbook, "Session memory compaction" (January 16, 2026), gives each one a heading: User Intent, Completed Work, Errors & Corrections, Active Work, Pending Tasks and Key References. The prompt that requests this six-part summary is stored in the variable `SESSION_MEMORY_PROMPT`.